**I revoked several permissions from Claude's Microsoft 365 connector and now want one back. What happens if I click Grant admin consent?**

It brings all of them back. You undo a revoke by opening one of the connector's admin consent links or by selecting **Grant admin consent** on the app's **Permissions** page in the Microsoft Entra admin center. Either route approves every permission that Claude's Microsoft 365 connector requests, not only the one you're missing. Once the approval goes through, return to **M365 MCP Server for Claude**, open the **Admin consent** tab, and revoke again each permission you want left out. For example, if you had removed `Chat.Create` on purpose, revoke it a second time.